A user who wants more information about ARAG insurance in Spain, or who wishes to carry on with a purchase after a conversation in Claude, receives approved contact details and opening hours for ARAG Direct Sales. Issuing a policy, taking payment, submitting an application or a lead, managing a claim and confirming that insurance has been accepted all lie outside what the connector in that conversation does. These boundaries belong to ARAG Spain Insurance Products, the ARAG Spain connector in the Claude marketplace.